Anthropic's article "Building AI agents for financial services" uses risk assessment to illustrate what an AI agent does. Without an agent, an analyst manually pulls data from five different systems, reviews it and updates the assessment. An agent can instead monitor transaction patterns across those systems, recognize concerning trends, draft updated risk recommendations based on current regulations and route them to the right analyst for approval. In the article's words, "The agent handles the coordination and analysis, while the analyst makes the final decision."